**Finding what a deployment sends to a new session**

To see which events a deployment delivers to a session right after that session is created, a Terraform configuration can read them through Anthropic's public-beta provider, `anthropics/anthropic`. The schema offers three nested attributes per event, named `user_message`, `system_message` and `user_define_outcome`, and none of them can be set because they are read-only. They sit inside each entry of the `initial_events` list, found under `items` in the `anthropic_beta_deployments` data source.

```text
items.initial_events      (Attributes List, read-only)
  system_message          (Attributes)
  user_define_outcome     (Attributes)
  user_message            (Attributes)
```